**What kind of key do I need to remove a plugin's installation setting?**

An Admin API key carrying the `write:plugins` scope. That is the accepted credential for the Remove Plugin Installation Setting endpoint of the Claude Plugins API, `DELETE /v1/organizations/plugins/{plugin_id}/installation_settings/{target}`, which clears an organization-owned Plugin's setting for the whole organization or for one RBAC Group. You can pass the key as a bearer token:

```bash
-H "Authorization: Bearer $ANTHROPIC_API_KEY"
```

The organization type matters too. The Plugins API serves Claude Enterprise organizations only; it is not available to Claude Platform (Claude Console) organizations or to organizations that have HIPAA readiness enabled.